**Large extraction jobs versus incremental delivery**

Sorting a large backlog of support messages into categories is a matter of scale, while filling in a single report on screen calls for output that arrives piece by piece. Claude structured outputs accommodate both. For the on-screen report, streaming sends the schema-following result in pieces. For the backlog, a 50 percent discount is available by submitting the requests through batch processing.